**Q: For Bitbucket Cloud over SSH on a Claude Code self-hosted runner, I pass `--git-ssh-rewrite bitbucket.org`. Is that right?**

The host to use is `ssh.bitbucket.org`. In self-hosted environments (public beta, Team and Enterprise plans), update the runner to v2.1.335 or later, then:

1. Add `--git-ssh-rewrite ssh.bitbucket.org` to the runner command and remove `--git-ssh-rewrite bitbucket.org`.
2. Allow egress to `ssh.bitbucket.org` on port 22, and add its host key to the runner's `known_hosts` file.
3. If the runner's SSH config has a `Host bitbucket.org` block, copy its settings, except `HostName bitbucket.org`, into a `Host ssh.bitbucket.org` block.

A runner that already passes `ssh.bitbucket.org` or `altssh.bitbucket.org` to the flag without `bitbucket.org` just needs the update, with the flag left unchanged.